A product manager at a scheduling-software company spends her mornings switching between an analytics dashboard and a chat with Claude, copying numbers from one window into the other. Her company tracks usage in Pendo, and she wonders whether that data could reach her AI tools without the copying.

The Pendo connector is meant for this. It is listed in the Claude marketplace at claude.com/marketplace/plugins/pendo, under the description "Connect to Pendo for product and user insights". It connects Claude to Pendo and brings product analytics and behavioral data, meaning data about how people use a product, into AI environments. To set it up, she opens the listing page and selects the "Add to Claude" link, which opens in a new tab.